Sofia opens a new Claude Code session in VS Code, asks for a small refactor of her mobile app's settings screen, and watches Claude get on with the work without asking her permission at each step. She expected confirmation prompts and wonders whether something is misconfigured.

Nothing is wrong. New Claude Code sessions in the terminal and in VS Code start in auto mode by default. In auto mode, Claude works without routine permission prompts. A separate model, called the classifier, checks actions such as shell commands and network requests.

If Sofia prefers to be asked, she can switch to manual mode, in which Claude asks before changing a file or running most commands. She presses Shift+Tab until the status bar shows "manual mode on." In Claude Desktop, the equivalent is choosing "Manual" in the mode selector.